**Reporting a paid speedup honestly**

A latency report that shows only the gain from a paid option hides how much was available for free. On the Claude API, the figures for a specified output shape or a reduced effort level, taken on their own, belong right beside the paid result, whose spend counts toward the cost limit. The numbers must come from the team's real workload. The paid option here is fast mode (the `speed` field), and its documentation page is the place to look up what gets faster, what the price multiplier covers, and which features are incompatible.